More context is not always better. Returns diminish as a prompt grows, the space is finite, and content that has stopped being relevant degrades model focus. Costs and limits add further pressure on a long conversation. A developer who wants to decide at runtime which parts of the history still reach Claude, and drop selected parts as the conversation grows, uses context editing on the Claude API. The feature is in beta and requires the `context-management-2025-06-27` header.